An agent's `bash` command may run inside your own sandbox, yet the command and its result become part of the conversation, and every model call carries the conversation up to that point. This holds when you host the whole Claude Managed Agents service: tool inputs and tool results go from your server to wherever the model runs. Self-hosted Claude Managed Agents calls that destination the inference provider, and its default is the Claude API.